Lucía maintains a Model Context Protocol (MCP) server that builds documentation sites. Partway through handling a tool call, it has to learn which directories the user's client considers relevant, and she is updating that step for protocol version `2026-07-28`.

Those directories are MCP roots. To obtain them while processing a client request, the server responds with an `InputRequiredResult`, a result that carries requests for input from the client. Its `inputRequests` field holds this request:

```json
{
  "method": "roots/list"
}
```

The client then retries the original request with the roots in `inputResponses`. Lucía's server SHOULD confirm first that the client declared the `roots` capability. This is maintenance of a deprecated feature: as of `2026-07-28`, existing implementations SHOULD migrate to tool parameters, resource URIs, or server configuration, and new ones SHOULD NOT adopt Roots.